Someone who uses Claude Code in the Desktop app through a third-party provider may find no working command for opening a pull request or for watching an open one, where a watch is Claude's continued work on the request. In that setup both commands can be turned off. The way around it is the Claude Code CLI, from which you run `/ship` to open the request or `/steward` to watch an existing one.